**The session event stream as the home of run events**

The session's event stream in Claude Managed Agents (beta) is the stream of the primary thread, and it carries the `workflow_run.*` events that report on workflow runs, the executions of multi-agent programs an agent writes. The same events come back when you list the session's events. They never trigger webhooks, so streaming and listing are how a client reads them.